To confirm that migrated code behaves like the COBOL it came from, AI drafts preliminary function tests checking that old and new outputs are identical. People judge whether that coverage is enough. They also set the performance benchmarks for modernized components and select the business scenarios that subject-matter experts must validate by hand. All of this is settled during planning, ahead of the first code change, in the COBOL modernization approach that Anthropic describes.